**Before I run some script a guide told me to run, I like to know what it's going to leave on my disk. What does skill-creator's `init_skill.py` produce?**

The skill-creator guide in the plugin-dev plugin (anthropics/claude-plugins-official) gives this command:

```bash
scripts/init_skill.py <skill-name> --path <output-directory>
```

It lists four things the script does. It creates the skill directory at the specified path. It generates a SKILL.md template, the file every skill requires, with proper frontmatter and TODO placeholders. It creates the example resource directories `scripts/`, `references/` and `assets/`. Finally, it adds example files in each of those directories, which can be customized or deleted. After initialization, you customize or remove the generated SKILL.md and example files as needed.